One stream is enough when a streamed Claude API request is refused and retried on another model: the retry carries on over it, and events the client has received stay valid. If the requested model refused before producing anything, the stream's opening event waits for the fallback attempt to begin, and that `message_start` already carries the fallback model's name. Next comes a block with a start event, a stop event and no deltas, and then the answer. The delta-free block is the `fallback` block of server-side fallback, which is in beta.